To save money, a grant-writing assistant on Claude Opus 5.6 alternates settings: one request carries `output_config={"effort": "low"}` for a small edit, and the next carries `output_config={"effort": "high"}` for a rewrite. The conversation holds a long cached set of funder guidelines, and the cache keeps being missed. The cause lies in how top-level effort works in the Claude Messages API. `output_config.effort` at the top level covers the whole request, and it shapes the rendered prompt. A different value on the following request can therefore invalidate prefixes cached on earlier turns, in whole or in part. The developer can hold the top-level value steady for the conversation. If the level has to vary, per-message effort, set by a `system` message in `messages`, keeps the cache on models that support it.